Two copies of the same request exist in a crossword clue generator's code base. One goes through the Anthropic C# SDK. The other is a hand-built HTTP call, kept only because the author occasionally needs to see the headers and status that the Claude API sent back.

The hand-built copy can go. Ordinary SDK methods deserialize the response into a C# class, and adding the prefix `WithRawResponse` opens access to the status code, the response headers and the raw response body. The prefix isn't limited to messages: it applies to any HTTP method call, on either a client or a service.

```csharp
using Anthropic;
using Anthropic.Models.Messages;

AnthropicClient client = new();

MessageCreateParams parameters = new()
{
    MaxTokens = 1024,
    Messages = [new UserMessageParam { Content = "Write a crossword clue for LANTERN." }],
    Model = Model.ClaudeOpus5_6,
};

var response = await client.WithRawResponse.Messages.Create(parameters);
```

The `MessageCreateParams` object is the same one that a plain `client.Messages.Create` call takes.